Authorship in Anthropic's clinical-trial-protocol skill follows four criteria of the International Committee of Medical Journal Editors (ICMJE): substantial contributions to conception/design or data acquisition/analysis/interpretation; drafting the manuscript or revising it critically for intellectual content; final approval of the version to be published; and agreement to be accountable for all aspects. In the preliminary protocols the skill drafts, investigators and key contributors are eligible, and sponsor representatives may be co-authors if they meet the ICMJE criteria. The steering committee or the principal investigator resolves authorship disputes.